**Which Microsoft apps does Claude for Microsoft 365 work with?**

Claude for Microsoft 365 reaches Microsoft's apps in two ways, and each has its own list. Add-ins put Claude inside Word, Outlook, Excel and PowerPoint. The M365 connector lets Claude search Outlook, Teams, SharePoint and OneDrive. Outlook is the one app on both lists, so Claude can work inside it through an add-in and also search it through the connector. Anthropic's Claude Science product guide lists Teams, SharePoint and OneDrive under the connector only, and Word, Excel and PowerPoint under the add-ins only.